An undergraduate named Aisha runs into a problem with her campus Claude account the night before an economics problem set is due. She is unsure whom to ask and considers writing to Anthropic herself.

For Claude for Education, Anthropic Support assists Primary Owners and Owners directly. These are two of the roles that manage the university's account. Aisha is an individual user, so she follows one of two paths:

1. Self-serve with the Claude Help Center at support.claude.com.
2. Escalate her question through the university's support channels.

Faculty and other individual users have the same two paths. A Primary Owner or Owner who wants details on their own support options can read the Help Center article "How to get support".